Reacting to one specific Claude API error code is a matter of catching that code's own SDK class. For the monthly spend cap, Python uses `anthropic.EnforcedSpendLimitReachedError`, TypeScript uses `Anthropic.EnforcedSpendLimitReachedError`, and C# uses `AnthropicEnforcedSpendLimitReachedException` from `Anthropic.Models` (not `Anthropic.Exceptions`). Since a class also catches its subclasses, placing `RateLimitError` or `AnthropicRateLimitException` earlier would swallow the spend-cap error.

```python
try:
    send_message()  # your code
except anthropic.EnforcedSpendLimitReachedError:
    ...  # spend cap
except anthropic.RateLimitError:
    ...  # any other 429
```